The event inbox is a durable list that every event source of an always-on agent writes to, including webhooks, scheduled tasks, and background jobs. Anthropic's guide "Building always-on agents" explains that it lets a single worker, the process that picks up events, start runs (periods of agent work) without losing or duplicating events. The inbox replaces the tempting approach of having each event source call the agent directly. That approach has failure modes: two events arriving at the same time can start competing runs, and a crash can lose an event entirely.